Claude Opus 4.7 ended 11 of its 148 Terminal-Bench 3 attempts at its output cap in Anthropic's runs of August 27 to 28, 2026. Terminal-Bench 3 is a public terminal-agent benchmark, run here on Claude Managed Agents at `high` effort. Cost per task was $8 USD to $15 USD for Claude Opus 4.7, and the same range held for Claude Opus 4.8 and Claude Opus 5. Those costs used list prices and the 5-minute cache lifetime.